Choosing the right export mutation for a TRES Finance report means picking among three options in the TRES MCP GraphQL API. The `transaction` export, which supports `timestamp_Gte` and `timestamp_Lte`, serves reports marked `LEDGER`. The `internalAccount` export handles those marked `ACCOUNTS` or `GENERAL`. The `organizationBalance` export applies to `ASSETS`, `BALANCE` and `HISTORICAL_BALANCE`. According to the tres-report-advisor skill of the TRES Finance plugin for Claude Code, the field carrying those marks is the report's `entitiesType`, obtained by calling `availableReportTypes`.